**Upgrading from Claude Haiku 4.5 to Claude Haiku 5.5: does thinking survive plain user turns now?**

*Chat app with tools, thinking and prompt caching.*

Yes, by default. Claude Haiku 5.5 preserves thinking blocks when user content other than tool results is added, so the prompt cache stays valid and earlier thinking remains part of the cached prefix. The same holds for Claude Opus 4.5 and later Opus models, Claude Sonnet 4.6 and later Sonnet models, and all Claude Fable and Claude Mythos models.

Claude Haiku 4.5 isn't in that group. On it, and on any other model outside the list, a non-tool-result user message invalidates the cache and removes all previous thinking blocks from context. User messages containing only tool results keep the cache valid either way.